An admin may find that a computer's allow rules for MCP tools, resources, and skills no longer work in Claude Code for signed-in developers. The cause can be an MCP allow list defined in the Enterprise Admin Console, either as `allowedMcpServers` in the JSON or through **Allowed plugin MCP servers**. Three managed settings on the computer yield only when the console sets its own: `claudeMd`, `statusLine`, and `allowedMcpServers`. Versions before 2.1.337 differ, discarding the computer's `statusLine` at sign-in, and its `allowedMcpServers` if `allowManagedMcpServersOnly` isn't also set.